**If I hand Claude the `operator-guide.md` from our release, what can it actually do for me? Just summarize it?**

More than that. Once Claude has read the file, it can help with three kinds of work on your self-hosted Claude Managed Agents server:

- configuring the server
- running the server
- writing code that connects to the server

`operator-guide.md` is the operator guide that ships in each release's archive, and it is written for that version. Give Claude the copy from the release you have installed, so that its help with settings, operation and client code rests on the guide for the server you run.